**The Product ARN and notebook behind a Voyage deployment on AWS**

Running a Voyage model on AWS ended with Voyage's notebook, which deployed the model using a Product ARN. That ARN had to be the one for the developer's region. The process also required creating a JupyterLab space in SageMaker Studio, and it began with subscribing to the model and accepting its terms. All of this made up the AWS Marketplace route, as given in the Claude documentation that Anthropic's July 2, 2024 Claude Cookbook guide on retrieval augmented generation used as a knowledge base.